Carbon Arc's MCP Server, available in the Claude marketplace, includes search by name among its core functions. A user can look up three kinds of things this way: companies, locations and metrics. The search is based on available data, so what it finds depends on the data that the Carbon Arc MCP Server has available.